**When open source licenses meet Anthropic's consumer terms**

Anthropic's software may contain open source software, which raises the question of how open source license terms relate to Anthropic's own terms for consumers. Anthropic addressed both points, the possible inclusion and the interaction between the two sets of terms, in the Consumer Terms of Service that took effect on April 15, 2024. Its list of key changes filed this clarification under "Open Source."